To see how long each completed task takes without running anything billed, a developer on the Claude API can group the calls that belong to the same task and combine what was recorded for them. Two records matter for each call: its timestamps and its `usage` object. Rolled up per task, they give real numbers for a latency profile at no API cost. These records are the application's own timing logs.